**The conversation history as a pattern Claude follows**

A Messages API request carries the earlier turns of the conversation, and the layout of those turns affects how Claude calls tools. Parallel tool use means that one assistant turn holds several `tool_use` blocks, each a request to run a tool. The application answers each request with a `tool_result` block. When those answers are spread over one user message per result, the history "teaches" Claude to avoid parallel calls. Incorrect result formatting is the most common reason for seeing fewer parallel calls than expected, so the history is the first thing to inspect.

The layout that keeps parallelism working has two messages:

```json
[
  {"role": "assistant", "content": [tool_use_1, tool_use_2]},
  {"role": "user", "content": [tool_result_1, tool_result_2]}
]
```

The layout that reduces it has three, because the results arrive in consecutive user messages:

```json
[
  {"role": "assistant", "content": [tool_use_1, tool_use_2]},
  {"role": "user", "content": [tool_result_1]},
  {"role": "user", "content": [tool_result_2]}
]
```

Async tools, an optional feature for slow custom tools, refine the rule. The shared user message must hold the first `tool_result` block of each call. A call that is still running sends its later blocks in later messages, and that is correct formatting.

One number shows whether the history is doing its job. Count all `tool_use` blocks across a run, and divide by the number of responses that contain at least one such block. Responses with no tool call stay out of the denominator. Working parallel tool use should give an average above 1.0.